`fallback_has_prefill_claim` is a flag in the `stop_details` of a Claude refusal, used with the fallback credit beta (`fallback-credit-2026-07-01`) when retrying on another model. Code uses it to decide whether to try continuing the partial response. Only an explicit `false` rules the continuation out. Some cloud platforms can omit the flag, so the Python SDK check is `is not False`, which lets a missing value through.

```python
details = response.stop_details  # the refusal
if details.fallback_credit_token:
    try_continuation = details.fallback_has_prefill_claim is not False
```